Nadia's incident-response agent fills its window with both large log dumps and long chains of discussion. She wants old dumps dropped and the discussion summarized, and wonders whether her current settings should stay the same.

Two Claude API context edits cover this. Tool-result clearing (`clear_tool_uses_20250919`, beta `context-management-2025-06-27`) replaces old tool results with placeholders. Compaction (`compact_20260112`) distills the context into a summary and suits dialogue and reasoning that can't be re-fetched.

The Claude Cookbook's context engineering example, published March 20, 2026, changed its clearing values when combining them. Clearing alone ran with a `trigger` of 30K tokens and `keep=4`, meaning four recent tool results survived. The run that used clearing, compaction and memory together had a higher clearing trigger and `keep=6`, so that clearing and compaction split the work. Nadia should test such values against her own agent's workload.